To keep requests small, a fitness-coaching app deletes the oldest messages once a chat gets long. Its developer, moving to Claude Mythos 5.2, assumes that outdated reasoning will just be ignored, and has written no error handling for it.

That assumption is wrong. Claude Mythos 5.2 uses preserved thinking: each `thinking` block's `signature` records the `system` prompt, the `tools` and all earlier messages. Deleting old messages changes that record, which invalidates every thinking block after the edit. When a replayed block no longer matches and the Claude API enforces the check, the default result is a 400 error. The same stale block fails again on each later request that replays it.

Dropping the block (`drop_block`) is opt-in and loses that reasoning. The API's own threshold compaction and context editing never count as edits, and for client-side work simple synchronous compaction is the recommended shape.